**Learning that a plugin's permission answer was overruled**

A person whose installed plugin loosened a `tool.check` verdict in Claude Code, or restated it with different words or a different rule, may see `The deny rule in your settings (<rule>) stands over <plugin>'s answer on this <tool> call (allowModsToOverrideDenyRules)`. Loosening and restating produce identical text. It shows up in both the transcript and the debug log, and it is not repeated for the same name and kind during that session. The line comes from sec-default, the built-in mod that keeps an organization's permission rules out of reach of plugins people install.